**Preserved-thinking audit list**

A preserved-thinking audit looks for code that alters `system`, `tools` or `messages` between requests of one Claude API conversation, since such edits invalidate later `thinking` blocks on models like Claude Fable 5.1. The places to inspect are:

- the request builder
- compaction or truncation
- reminder or context injection
- media handling
- persistence and resume, meaning anything that re-reads the conversation from a store and re-renders it
- process restart and deploy
- plugin or MCP connection
- sub-agent transcripts
- model switching